**Recognizing MCP settings in Go, C#, Java, and PHP code**

Go code that configures Model Context Protocol (MCP) servers for Claude Managed Agents (beta) uses `MCPServers` and `MCPServerName`, while C# writes `McpServers` and `McpServerName`. Those two languages share `DefaultConfig` and `PermissionPolicy`. Java and PHP use `mcpServers`, `mcpServerName`, `defaultConfig`, and `permissionPolicy`. In each language these spellings stand for the same four fields: `mcp_servers`, `mcp_server_name`, `default_config`, and `permission_policy`.